A moving company runs a PHP quote form and a Ruby back office, both on Claude's beta messages. Each copies the same two settings on or off every turn, whoever the speaker is. After the upgrade to API version `2026-10-21`, the Ruby side crashes, while the PHP side loses the settings on most turns.

Both symptoms have one cause: the clear-at and output-config fields now exist only on `BetaSystemMessageParam`, the class for a beta system message.

In the PHP SDK, `BetaMessageParam::with()` drops `clearAt` and `outputConfig` when the role is user or assistant. In Ruby SDK v2, calling `clear_at` or `output_config` on a user or assistant message raises a `NoMethodError`; earlier it returned `nil`.

The fix in both languages is to set and read these fields on system messages alone, which in Ruby means checking `message.role` before making either call.